Two weeks ago, a caterer named Owen agreed on a headcount by phone, and he now disagrees with his client about the number. He wants to find that call and check the recording, and he asks whether Claude has any means of reaching call history on RingCentral.

RingCentral Phone, a plugin on the Claude marketplace, says it lets users check call recordings and review message details. Its tools for call logs, recordings and message records include these five:

```
list_user_call_log
list_message_store_records
platform_read_user_call_record
platform_read_call_recording
platform_read_call_recording_content
```

The listing gives these as names without individual descriptions. Owen doesn't need to memorize them: the plugin takes natural questions and can retrieve the relevant information from his RingCentral account, so he can ask about the call in plain words.